A client reading an industry report may be looking for M&A targets, working on its competitive positioning or weighing market entry. For client work, Claude is told to shape the report's "so what", its practical takeaway, around that client's particular circumstances. The instruction is conditional on the overview being for a client, and it appears among the Important Notes of the sector-overview skill in Anthropic's anthropics/financial-services GitHub repository.